**`spend_limits_admin_api_writes_not_enabled`**

`spend_limits_admin_api_writes_not_enabled` is an error code that the Claude API's beta Delete Spend Limit endpoint (`DELETE /v1/organizations/spend_limits/{spend_limit_id}`) can return. It comes with HTTP status 403 and appears as the value of `error.details.error_code` in the response body. The code means that the organization cannot retrieve, set or delete spend limits with an Admin API credential, so its meaning covers retrieval as well as setting and deleting.